**How to report a bug to Claude Code**

Anthropic's guide on scaling agentic coding uses the term "context gap" for the problem of vague bug reports. A message like "This isn't working" or "The button is too big" leaves the AI with nothing to work with, which the guide says leads to wasted iterations and frustrated debugging. It suggests erring toward over-sharing context with Claude and giving clear, actionable feedback. Its recommendations translate into five steps.

1. **Paste the whole error.** Replace "it crashed" with the full error message, the stack trace and the specific action that triggered the failure. Copy terminal output, browser console errors or IDE error panels directly into the Claude Code session.

2. **Describe the environment.** List the operating system, language versions, framework details and relevant dependencies. The guide explains that Claude Code needs to understand the technical stack to provide accurate solutions.

3. **Show visual problems and describe them exactly.** For UI issues, take screenshots and state what is wrong. The guide prefers "the login button extends 20px beyond the container border on mobile screens" to "the button looks weird." For command-line tools, share the terminal output from before and after.

4. **State expected and actual behavior.** Write the difference as clear acceptance criteria, which give Claude Code concrete targets to work toward. The guide's example reads:

```
Expected: API returns 200 status with user data. Actual: Returns 401 with 'invalid token' message.
```

5. **Include the relevant files.** Share the specific code files, configuration files or data connected to the issue. In the guide's words, "Claude Code can't debug code it can't see."